Callum already has his database tooling connected in VS Code and wants Claude to use it in the terminal too. He copied the editor's `mcp.json` into his project's `.claude/` folder as `.mcp.json`, and nothing connects.

He made two mistakes, and either one stops MCP servers from loading in Claude Code. The first is location: project MCP configuration goes at the repository root as `.mcp.json`, not inside `.claude/`. The second is the key: VS Code's `mcp.json` keeps servers under a top-level `servers` key, while Claude Code expects `mcpServers`.

Callum moves the file to the root:

```bash
mv .claude/.mcp.json .mcp.json
```

He then renames the top-level key from `servers` to `mcpServers`. The `/mcp` command shows connected servers and their status. A project server also needs his approval before its tools appear.